The matter-workspace skill of Anthropic's corporate-legal plugin (claude-for-legal repository) does not auto-route outputs. It tells a substantive skill, one doing the legal work itself, which matter folder is active; that skill decides where to write and what to put there. Nor does matter-workspace judge whether cross-matter access is appropriate. It reads the `Cross-matter context:` flag in the practice-level CLAUDE.md, which governs reading across matter folders, and obeys it.